**What else counts as input after a Claude Opus 4.1 migration?**

Input token estimates built for Claude Opus 4.1 leave something out when applied to Claude Opus 5.6. On the older model, reasoning from previous turns is stripped and so doesn't occupy context later on. On Claude Opus 5.6 it remains in context and adds to the input tokens of subsequent Messages API requests in that conversation. The items to add to the estimate are the thinking blocks from earlier turns.